An engineering lead at a startup has to pick a language model for a support product and wants to know what criteria other teams used. Decagon, a software platform that powers customer support with AI agents, went through this choice and settled on Claude.

According to Anthropic's Decagon case study, Decagon evaluated various AI models before deciding. It selected Claude for two reasons. The first was Claude's ability to digest complex instructions and act on them. The second was its enterprise-grade security. Decagon's agents work for enterprises, connect to existing ticketing systems and customer databases, and handle complex processes that previously required human agents. The engineering lead can note both criteria, instruction handling and security, as the ones Decagon applied.